**"It is not exactly the reserved name it appears to be."**

This sentence ends a variant of Claude Code's refusal to add a plugin marketplace whose name is another spelling of a reserved name. Claude Code uses the variant when the name would need shell quoting. In full it reads:

```text
This marketplace's name is another spelling of "<reserved>", a reserved marketplace name. It is not exactly the reserved name it appears to be.
```

Renaming the marketplace and adding it again resolves the error.